**Enable Claude Tag in Slack**

**Enable Claude Tag in Slack** is the switch at the top of the Claude Tag admin settings page, `claude.ai/admin-settings/claude-tag`. While it's off, Claude is off in every Slack channel and in direct messages as well. That sets it apart from **Respond in all channels** and from the workspace and channel enable switches, which leave direct messages from members who have connected a Claude account working.